How a service authenticates decides which kind of credential a Claude Tag Bundle needs. HTTP headers call for `bearer`, HTTP Basic authentication for `basic`, a Google Cloud service account's key file for `gcp_service_account_key`, and a signed JSON Web Token exchanged for an access token for `oauth2_jwt_bearer`. The Claude Tag API (beta, Claude Enterprise organizations only) adds, updates and deletes these four types. The chosen name goes in `auth.type`, with that type's fields beside it inside `auth`.